**Q: I'm writing my first MCP config file for the Claude Code Base Action. What shape should the JSON have?**

Start with one object whose top-level key is `mcpServers`. Under it, each key is the name of an MCP server, and its value is an object with three fields: `command` (such as `"node"`), `args` (a list such as `["./server.js"]`) and `env` (environment variables, for example an API key). The README of the Claude Code Base Action, the GitHub Action that runs Claude Code in workflows, gives this format:

```json
{
  "mcpServers": {
    "server-name": {
      "command": "node",
      "args": ["./server.js"],
      "env": {
        "API_KEY": "your-api-key"
      }
    }
  }
}
```

Point the `--mcp-config` flag in the action's `claude_args` input at the file to use it.